A cloud administrator would rather have his team use their Microsoft sign-in than pass around a shared key when they reach Claude from the terminal.

The `ant` CLI, the official Claude Platform command-line tool, can authenticate to Claude in Microsoft Foundry with a Microsoft Entra ID access token instead of an API key. Each person names the resource and sets the token:

```sh
export ANTHROPIC_FOUNDRY_RESOURCE=my-resource
export ANTHROPIC_FOUNDRY_AUTH_TOKEN="$(az account get-access-token --resource https://ai.azure.com --query accessToken -o tsv)"
```

He warns the team about one limit: `ant` doesn't refresh this token. When commands that worked earlier start failing, an expired token is worth checking first. Once it expires, the person has to run the second `export` line again to set a new one.